An application that relies on the default `effort` will see it go from `high` to `medium` after leaving Claude Sonnet 5 for the current Sonnet model. It also gets cache reads at 5% of base input instead of 10%, an October 2026 knowledge cutoff instead of January 2026, and adaptive thinking (the model sets its own thinking amount) that is always on. The $2 / $10 per million token price, 1M context and 128K max output stay put. That model is Claude Sonnet 5.6.